The operations lead at a community theatre says that the rehearsal-scheduling agent, which runs on Claude Managed Agents, handles tangled cast conflicts too shallowly. The developer's workaround so far has been to paste "think much longer" into the instructions, and now they are looking for a real setting.

In Managed Agents, the setting to use is effort, configured on the agent's model. It stands in for the token budget that Messages API developers know from extended thinking, where a request carries `thinking` with type `"enabled"` and a `budget_tokens` value. Extended thinking is deprecated, and Managed Agents does not offer it at all.

Two conditions are worth knowing. Newer models in Managed Agents use adaptive thinking, where effort gives control over depth and cost. Claude 4.5 models get manual thinking, which Managed Agents enables itself with a fixed budget that cannot be changed.